**My request to add a project tag value timed out. Will a retry create a duplicate, and what should I look at in the reply?**

Retry freely. In the beta Admin API for Claude Enterprise project tags, adding a value to a tag key's list is safe to repeat: when the value is on the list already, you get it back unchanged. The reply is a `project_tag_value` object showing the value as it stands on the list:

```json
{
  "type": "project_tag_value",
  "project_tag_key_id": "tkey_011CApj74oBi3YEPAowfXi4W",
  "value": "CC-4410",
  "created_at": "2026-12-01T17:15:42Z",
  "archived_at": null
}
```

`project_tag_key_id` names the tag key that holds the value. Check `archived_at` as well: a timestamp there in place of `null` tells you that the value is archived.